A weekly health report for one Chameleon project is available through a command in Claude. That command belongs to Chameleon Control, the marketplace plugin that lets users ask about the buildings, apartments and controllers they manage in Chameleon Admin. Its scope is a single project, and its name is `/project-health`.